Service accounts appear as the `actor`, the identity a request is attributed to, in three cases in Claude's Usage and Cost Analytics API (beta). With a service account key, the linked account is the `actor` and the key's ID is in `api_key_id`. With a Workload Identity Federation token, the `actor` is the service account that the token acts as. Token usage from some Claude Managed Agents sessions goes to an Anthropic-managed service account (`svac_...`), which isn't listed with the service accounts the organization creates.